**Q: When Claude Code searches the web, has it actually read the pages it lists? I assumed the search pulled in the full text.**

It hasn't read them at that stage. WebSearch, the built-in search tool in Claude Code, sends a query to Anthropic's web search backend, and what comes back is a set of result titles and URLs. The tool doesn't fetch the pages behind those links.

Reading is a second step that uses a different tool. When Claude wants the content of a result, it follows up with WebFetch on that URL. Researching a topic in Claude Code therefore involves two tools: WebSearch to find candidate pages and WebFetch to read them.